Hana changed the instructions of the agent that triages her game studio's bug reports. It seems better on one report, but she wants evidence across several known cases.

The build kit from Anthropic's launch-your-agent skill includes an `evals/` folder for this. It holds the golden set, a collection of test cases with known-good answers. Each case has its own folder containing `input.*` and either `expected.md` or a known-good artifact.

The script `run-evals.sh` loops over the cases. For each one it creates a Claude Managed Agents session and kicks it off, then collects the `outcome_evaluations[]` verdicts from the Outcome grader along with usage. The results are written to:

```
evals/results-<agent-version>.json
```

Because the agent version is part of the file name, Hana's revised agent gets its own results file, separate from the earlier version's.